**Upgrading from Claude Opus 5 to Claude Opus 5.5 next sprint. What should go on the checklist for effort?**

Three items. First, the default changes. Claude Opus 5 and earlier Opus models default to `high` in the Messages API, while Claude Opus 5.5 defaults to `medium`. Any request that omits `effort` from `output_config` will run one level lower after the upgrade.

Second, retest. Claude Opus 5.5 supports all five levels (`low`, `medium`, `high`, `xhigh`, `max`). Start with `medium` and try several levels on your own tasks instead of carrying settings over.

Third, check the output cap. At `xhigh` or `max`, set a large `max_tokens`, because it is a hard limit on total output, thinking plus response text.